**Briefing: Outlook in the claude-for-msft-365-install plugin**

*Summary.* Anthropic's claude-for-msft-365-install plugin treats Outlook as its own deployment of the Claude Office add-in. A manifest is the XML file that an admin uploads to Microsoft 365 Admin Center, and Outlook's is built apart from the one shared by Excel, Word and PowerPoint, because Microsoft's `MailApp` schema differs from the `TaskPaneApp` schema those three apps use.

*Building it.* The same `build-manifest.mjs` script handles Outlook when given the `outlook` host argument and the output name `manifest-outlook.xml`. It takes the same provider keys that were passed for the office manifest.

```bash
node "${CLAUDE_PLUGIN_ROOT}/scripts/build-manifest.mjs" outlook manifest-outlook.xml \
  <provider keys> \
  graph_client_id=<value>
```

*The one conditional key.* Outlook reads mail and calendar through Microsoft Graph. The `graph_client_id` argument names the organization's own Entra app and belongs on the command line only if the organization is not using Anthropic's app by way of the consent URL. Otherwise it is omitted.

*What the script enforces.* Key names are checked strictly, and any key the script does not recognize causes a hard failure. Values get lighter treatment: the script warns when one has an unexpected shape but lets the build proceed, on the reasoning that an organization's infrastructure may look different.

*Leaving Outlook out.* An admin who wants the add-in in Excel and PowerPoint but not in Outlook makes no deletions anywhere. The Outlook manifest is a separate file, so the admin just never generates it.